# Questions about leaving a Claude Code watch on a long review

A watch is the work that Claude keeps doing on a pull request from your Claude Code session, once `/ship` has finished its review or you've typed `/steward`. It's available for GitHub with Claude Code v2.1.333 or later, and for GitLab, Bitbucket and Azure DevOps with v2.1.348 or later.

**Will it last through a two-week review?**
No. A watch ends when seven days pass. Merging or closing the pull request ends it sooner, and so does a label from PR Steward, the separate agent that an organization sets up. An error, a declined prompt or a usage limit can also end it early.

**Is closing the pull request a sure way to end it?**
Not in every case. When a watch can't see checks or comments, it can keep going after the pull request is closed.

**How do I resume?**
Type `/steward` at the prompt, along with any base branch or bot that you named before. If you had added a review bot called `my-lint-bot`, type `/steward +my-lint-bot`. A pull request that carries a PR Steward label needs you to take over from PR Steward first.

**Should I add every reviewer and bot?**
Add only those you trust, because comments can lead Claude to run commands and push. Filtering by author isn't a security boundary. On Bitbucket and Azure DevOps, Claude can act on comments from default and required reviewers who lack push access.

**Can answering comments cause a merge?**
Yes, if auto-merge or auto-complete is on for the pull request. The host then merges once the checks and reviews allow, and a thread that Claude resolves can be what brings that about. Turning off auto-merge or auto-complete prevents this.